`getToken` is the JavaScript example for Server-to-Server (S2S) OAuth in the Zoom plugin, a partner-built Claude plugin in anthropics/knowledge-work-plugins. It calls `axios.post`, encodes the body with `qs.stringify` from `query-string`, and reads `ZOOM_ACCOUNT_ID`, `ZOOM_CLIENT_ID` and `ZOOM_CLIENT_SECRET` from `process.env`. The Basic header is built with `Buffer.from(...).toString('base64')`.

```javascript
const axios = require('axios');
const qs = require('query-string');

const getToken = async () => {
  const response = await axios.post(
    'https://zoom.us/oauth/token',
    qs.stringify({
      grant_type: 'account_credentials',
      account_id: process.env.ZOOM_ACCOUNT_ID
    }),
    {
      headers: {
        'Authorization': `Basic ${Buffer.from(
          `${process.env.ZOOM_CLIENT_ID}:${process.env.ZOOM_CLIENT_SECRET}`
        ).toString('base64')}`,
        'Content-Type': 'application/x-www-form-urlencoded'
      }
    }
  );

  return response.data; // { access_token, expires_in, scope, token_type }
};
```